**Did the refresh token reach the server?**

Whether a refresh token can be resent depends on whether `auth.claude.com` received and used it. If the request never got there, the token is untouched and a later attempt is fine; a connect timeout falls in this group. If the request went out and the wait for an answer ran out, the refresh may be in progress. Halt that customer's refreshes, hold back the token, and have them link again. In Linked billing (Claude Platform OAuth, beta) that case is a read timeout, and an unrecoverable lost answer is treated the same way.